Network rules in `policy.yaml`, the policy file of the NVIDIA OpenShell quickstart for Claude Managed Agents, are written one per host. Each rule should name the narrowest `binaries` and the narrowest `access` or `rules` that work. This entry under `network_policies` lets `curl` read from one host:

```yaml
  example:
    name: example
    endpoints:
      - host: example.com
        port: 443
        protocol: rest
        enforcement: enforce
        access: read-only
    binaries:
      - path: /usr/bin/curl
```

OpenShell matches a rule against a program or any of its parent processes. A rule for `/usr/local/bin/ant` therefore covers the agent's shell as well.